**What if I hand `/feature-dev` a vague one-liner? Does the first phase deal with that?**

It does. Phase 1 of the Feature Development Plugin's `/feature-dev` command is called Discovery, and its goal is to understand what needs to be built. Claude is instructed to begin by creating a todo list that covers all the phases. When the feature is unclear, it should ask you three things: what problem you are solving, what the feature should do, and whether any constraints or requirements apply. The phase closes with Claude summarizing its understanding and confirming that summary with you.